`cmek_feature_unsupported` is an HTTP 400 error code returned by `GET /v1/organizations/claude_code/managed_settings/rbac_group_default` in the Claude Code Managed Settings API, a beta for Claude Enterprise organizations only. It signals that the stored settings document currently cannot be read or replaced. The organization can contact support. If it no longer needs these settings, it can instead delete the group's settings or clear the default.